# Comparison: Two Sets of Group Tools in the Relativity Plugin for Claude

Governing access in RelativityOne is one of four jobs that the Claude marketplace listing gives for the Relativity plugin. The other three are standing up matters, managing workspaces and analyzing usage. The plugin's page is claude.com/marketplace/plugins/relativity, where it appears under the tagline "Organize Data. Discover the Truth. Act on It." with an "Add to Claude" button.

The word "group" appears in two separate sets of the plugin's tools. One set links users to groups. The other links groups to workspaces.

| Action | Users and groups | Groups and workspaces |
|---|---|---|
| Add | `relone_add_user_to_group` | `relone_add_workspace_group` |
| Remove | `relone_remove_user_from_group` | `relone_remove_workspace_group` |
| List the link | `relone_list_user_groups`, `relone_list_group_users` | `relone_list_workspace_groups` |
| List the records themselves | `relone_list_users`, `relone_list_groups` | Not part of this set |
| Tool count | Six | Three |

Both sets offer an add tool and a remove tool. They differ in listing. The user side has two tools for the relationship, `relone_list_user_groups` and `relone_list_group_users`, whose names reverse the same two nouns. The workspace side has one, `relone_list_workspace_groups`, for the groups attached to RelativityOne workspaces.

The naming patterns also differ. User-side changes use a preposition, as in "user_to_group" and "user_from_group". Workspace-side changes use the compound "workspace_group" with no preposition. A request to put a person into a group therefore matches `relone_add_user_to_group`, while a request to attach that group to a workspace matches `relone_add_workspace_group`.